**`enforcement_actions` on a compliance review case**

`enforcement_actions` is an array on each case returned by the Claude API's beta List Review Cases endpoint (`GET /v1/compliance/review/cases`). It holds the actions Anthropic recorded, oldest first. The type `refusal` means at least one listed message ended in a refusal, `warning_letter` means Anthropic emailed the organization a warning, and `organization_banned` means Anthropic suspended the whole organization. Anthropic can append actions after sending the case, and a lifted action remains in the array.

```json
"enforcement_actions": [
  { "type": "refusal" },
  { "type": "warning_letter" }
]
```